"Output blocked by content filtering policy" is what Claude Code shows when the API's output content filter stops a streaming response and then stops its retry as well. The retry happens when the filter stops the first response before Claude has either finished thinking or started any text or tool call. In that case Claude Code re-sends the request one time, within its retry budget of automatic retries.